# Troubleshooting: `/config` has no Idle compaction row

**Symptom.** You run `/config` in a Claude Code terminal session to switch idle compaction off or on, and the **Idle compaction** row is absent. Idle compaction is the feature that replaces a long, unattended conversation with a summary. When the row is present, a change to it is saved in your user settings and applies right away.

**Check the version first.**

* Before v2.1.290, Claude Code ignores the `idleCompaction` key altogether. Turn off `autoCompactEnabled` to stop idle compaction.
* From v2.1.290, the key works, but the row needs v2.1.302 or later. In between, edit a settings file:

```json
{
  "idleCompaction": false
}
```

**On v2.1.302 or later, look for two causes.**

1. *Something overrides your user settings.* A value for `idleCompaction` in managed settings, in the `--settings` flag, or in a project or local settings file takes priority over the user file that `/config` writes to. Find where the key is set and change it there.
2. *Feature flags can't be fetched.* This cause is limited to versions before v2.1.314. Where Claude Code is unable to fetch feature flags from Anthropic, idle compaction doesn't run, so nothing needs turning off.

**Don't confuse it with a different row.** **Rewind code (checkpoints)** also lives in `/config` and also writes to your user settings, but its key is `fileCheckpointingEnabled`. That toggle concerns the file snapshots that `/rewind` restores.